A user of a real estate agency's booking site has just approved its Zoom access, and the developer now holds a code from the redirect but no token to call the API with. The zoom-oauth skill in the partner-built Zoom plugin (anthropics/knowledge-work-plugins) gives the exchange step of the authorization code flow:

```bash
POST https://zoom.us/oauth/token?grant_type=authorization_code&code={CODE}&redirect_uri={REDIRECT_URI}

Headers:
Authorization: Basic {Base64(ClientID:ClientSecret)}
```

The request carries the code and the redirect address, and it authenticates with the Base64-encoded Client ID and Client Secret. When the app uses PKCE (Proof Key for Code Exchange), it adds a `code_verifier` parameter.

Two tokens come back. The `access_token` arrives with `expires_in: 3600`, which is 1 hour, and the `refresh_token` lets the site obtain a new access token afterwards.